**For more creative taglines from Claude Sonnet 5.5, which sampling knob should I turn up?**

None of them, because Claude Sonnet 5.5 (`claude-sonnet-5-5`) doesn't let you set those parameters. A request that sets `temperature` returns a 400 error, and the same goes for `top_p` and for `top_k`. Any one of the three is enough to fail the call, so swapping one for another won't get you around it.

Leave all three out of requests to this model. If your code builds requests from a shared configuration that fills in one of these fields for every model, strip the field before the call goes to Claude Sonnet 5.5.